Two teams at a museum network compare notes on their exhibit-guide chatbots. Both say they use Microsoft Foundry, and both set a token allowance for reasoning. One does so with Claude Opus 4.5, while the other finds only Claude Haiku 4.5 listed as supported.

The difference is hosting. The setting is extended thinking (`thinking.type: "enabled"` with `budget_tokens` on the Messages API), and Microsoft Foundry's support for it comes in two versions. Foundry hosted on Azure offers it on Claude Haiku 4.5 and no other model. Foundry hosted on Anthropic has it available on Claude Haiku 4.5 and Claude Opus 4.5, and deprecated on Claude Opus 4.6 and Claude Sonnet 4.6.

Each team should first confirm which hosting it has. A thinking budget on Claude Opus 4.5 calls for Foundry hosted on Anthropic, and Claude Haiku 4.5 suits code shared across both.